The **Seats and spend caps** step of the Claude for Government tenant setup wizard lets a tenant administrator give each organization seats and, optionally, a spend cap. It shows a seat-count field only for the first seat tier (seat tiers set each person's spend limits). Control over each individual tier is on the full **Seats** page after setup, and caps can be adjusted later from the tenant **Billing** page.